**Web fetch setting in Claude for Government**

**Web fetch** lets Claude fetch web pages in Claude Desktop and Claude Code. Administrators of Claude for Government find it under Integrations on the admin portal's **Config** page. It is on by default. That differs from **Web search**, the separate setting that lets Claude search the web in the same two products, whose default is off.